Which filter should come first when narrowing thousands of companies down to a handful? Devon, who sells payroll setup to small firms, has Apollo connected and asks that question before his first search. In Anthropic's Small Business plugin, the lead-finder skill's sourcing guide tells Claude to filter on the dimensions of the customer profile and to pull contacts and signals in the same pass. It ranks the Apollo filters in rough order of value for this segment:

1. Industry and sub-industry
2. Employee count band
3. Location radius from the owner
4. Technologies in use, where that indicates fit
5. Recent hiring activity
6. Funding or ownership change

The order is approximate, and the technology filter counts only when it says something about fit. For Devon, industry and headcount sit at the top, followed by distance from his office.